An attorney opening an internal investigation with Anthropic's claude-for-legal `employment-legal` plugin does not have to describe the allegation up front. With no description supplied, the skill prompts for the details itself:

```
/employment-legal:investigation-open
(skill will ask for details)
```

A short summary can also be passed along with the command, matching the argument hint "[brief description of the allegation]". Either way, the command `/employment-legal:investigation-open` invokes the skill named `investigation-open`.